`slab/` and `safeguards-data/slab/` are the locations in your S3 bucket to watch when you verify Enterprise Frontier Safeguards (EFS, beta) on Claude Platform on AWS. Send the workspace test requests that hold no sensitive data. Once your bucket selection takes effect, new objects show up under one of those locations in the bucket chosen under **Sealed Safety Data storage**. Hold real traffic until 10 minutes have passed since the first new object. If another workspace already writes to the bucket, these objects prove nothing, so ask your Anthropic account team first.